**A colleague told me word counts and bullet-versus-paragraph choices have to go in a separate rules list above my XML template for Claude. True?**

No, they can sit inside the tags. When you hand Claude an example format as an XML template, the placeholder text in each element can describe what belongs there, including how long it should be and what style to use. Anthropic's competitor-analysis prompt does this:

```text
<overview>A 50-word summary.</overview>
<strengths>- Bullet points</strengths>
<strategy>A 30-word strategic response.</strategy>
```

The first and last placeholders set lengths of 50 and 30 words, and the middle one calls for a bulleted list. Each instruction lives in the field that it governs, so the template carries the structure and the per-field directions together.